`gcp_project_not_verified` and `region_not_supported` are two HTTP 400 codes that the Claude API's beta Update Google-Managed Project Data Controls endpoint can return. `gcp_project_not_verified` indicates that the organization has not proved it owns the Google Cloud project that holds the key or bucket. `region_not_supported` indicates that the request names a region code that the control does not take from this organization. For either code, the error message names the field at fault.